The rule of thumb in the Claude for Legal contributing guide reads: "if a QA test passes only because a guardrail fired, add the behavior to the SKILL.md directly." Here a guardrail is one of the shared protections in a plugin's `CLAUDE.md`, and `SKILL.md` is the step-by-step instruction file for one skill. The guardrail is not removed afterward. It stays in place ("belt and suspenders"), while the skill now carries the knowledge it needs on its own.